Calls to a hobbyist's library-catalog tool sometimes arrive with fields he never defined, and he wants those rejected while each real field explains itself. His MCP server depends on v1 of the TypeScript SDK, which is the version covered by the Node/TypeScript guide in Anthropic's mcp-builder skill (anthropics/skills repository). That guide's sample tool defines its input with Zod, a library for runtime type validation. The object schema ends in `.strict()`, which forbids extra fields, and every field carries a `.describe(...)` text. This is a shortened form of the sample:

```typescript
const UserSearchInputSchema = z.object({
  query: z.string()
    .describe("Search string to match against names/emails"),
  offset: z.number()
    .int()
    .min(0)
    .default(0)
    .describe("Number of results to skip for pagination")
}).strict();
```

The schema object itself is then passed in the tool's config as `inputSchema: UserSearchInputSchema`. The guide requires a Zod schema object there, not a JSON schema.